The recurrence check in Claude for Manufacturing's root-cause-capa skill does not re-derive whether a problem has happened before. The nonconformance report (NCR) already carries a recurrence finding from the history search done at its creation, and the skill reads that finding forward and weights it heavily. One value needs care:

```
no_searchable_history
```

According to the skill, this is not a first occurrence and must never be written as one.